**Worked example: planning a month of smart reports**

Consider an admin at a company on Claude Enterprise who wants to decide where to invest further in Claude. Smart reports, which show what a team accomplishes with Claude and what it costs, suit this goal, since Anthropic describes them as a way to understand adoption and plan investment.

First, the feature has to be switched on, because smart reports are off by default.

Next comes the count. The organization can run up to 10 reports a month at no charge. If the admin wants one report for each of four teams, that uses four of the 10 and leaves six free reports for the rest of the month.

For every report, the admin makes three selections: the team, the date range, and the products to include. The engineering report, for instance, might cover the previous month and include Claude Code and chat.

When a report is ready, the admin turns to its recommendations, which arrive as one list. Some entries name recurring workflows that could become skills, and others name rules to add to the company's code repository.

Suppose that a manager then asks to use the engineering report to rate one developer ahead of a promotion decision. That request falls outside the feature's purpose. According to Anthropic, smart reports aren't for evaluating individual performance or for making employment decisions, so the admin keeps the report to questions of team adoption and investment.